**Before I run this in Python, what will it actually create, and where does the data end up?**

```python
client = anthropic.Anthropic()

destination = client.organization.telemetry_destinations.create(
    endpoint_url="https://gateway.example.com/otlp",
    headers={"authorization": "Bearer YOUR_OBSERVABILITY_API_KEY"},
    traces={"content_mode": "metadata_only"},
    workspaces={"type": "all"},
)

print(destination.id)
```

This Anthropic Python SDK call adds an OpenTelemetry destination, which tells the Claude API where to send spans. `endpoint_url` and `headers` identify your observability platform's OTLP endpoint and authenticate with it. `"metadata_only"` selects metadata-only span content, and `{"type": "all"}` covers every workspace in the organization. The last line prints the new destination's ID.

The client must use admin credentials. On the Claude API, that means an admin CLI sign-in or an `org:admin` token for a service account with the admin role. Once delivered, the traces are held outside Anthropic by the service you chose, under that service's retention and access controls.